**My manager wants a disruption estimate. I told her our self-hosted Claude Managed Agents sandboxes would only be at risk during the `helm upgrade` when we adopt Agent Sandbox `v1beta1` on GKE. Was I right?**

The window is wider than that. Sandboxes, the pods where workers run an agent's shell and file tools, can stop working from the GKE cluster upgrade until the whole move from `v1alpha1` to `v1beta1` ends. The cluster upgrade belongs to the first of six steps and the chart's `helm upgrade` to the third, so the risk starts earlier and lasts through the three steps that follow.

Plan for it in two ways. Rehearse the move on a staging cluster first, and then schedule the real one for a time when few sessions are running.